# On-Call Runbook: Tool Activation Alerts

This runbook is for a service on Claude Fable 5.2 (Claude API, preserved thinking), where a `thinking` block is valid only if the `system` prompt, `tools` and messages before it are resent unchanged.

**Expected behavior.** When an MCP server connects, a plugin loads or a permission is granted mid-session, the service appends the new tool to `tools` with `defer_loading: true` on that turn. It also appends a `role: "system"` message holding a `tool_addition` block.

**Alert: a 400 follows a tool activation.**

1. Look at the message before the system message. If it is a paused assistant turn ending in a server-tool result, the position is the cause. The API accepts a text-only system message there but rejects a tool change. Resume the paused turn, then send the change after a user message, for example the `tool_result` turn.
2. Confirm that the request enables `mid-conversation-tool-changes-2026-07-01`. This one beta covers both `tool_addition` and `tool_removal`. Plain system messages succeeding in the same conversation prove nothing about it, because on Claude Fable 5.2 they need no beta; only `clear_at` and the tool-change blocks do.

**Alert: the system prompt differs between two requests.**

1. Search the logs for a declared render boundary at that point. The valid ones are a new conversation, a user-invoked reset and a post-compaction request that sends no thinking blocks.
2. If a boundary is logged, the difference is intentional and the alert can be closed.
3. If none is logged, either the prompt was re-rendered by mistake or a deliberate boundary went unrecorded. Find out which, because the log entry is what separates an expected diff from a bug.